**The `model` key in a Claude Approvals classifier's `def.yml`**

`model` in `def.yml` names the model that a custom Claude Approvals classifier uses, and changing it to a lower-cost model is one way to limit what the classifier costs. For example, replace `model: opus` with:

```yaml
model: sonnet
```

Runs are billed by tokens to your organization's usage credits. Claude Approvals is in public beta for organizations on Team and Enterprise plans.